`BetaManagedAgentsBedrockSession` is the object that Create Session (Amazon Bedrock), the beta Claude Managed Agents endpoint `POST /anthropic/v1/sessions`, returns. It has `type: "session"` and an `id` that begins with `sesn_` and runs to at most 64 characters. Among its fields are `agent`, `archived_at`, `budget`, `created_at`, `created_by`, `environment_id`, `metadata`, `outcome_evaluations`, `resource_arn` and `resources`. `archived_at` is null if the session is not archived, and `created_by` is null when no creator was recorded.